**What a cloud thread starts with**

A cloud thread is a worker session that a Claude Code project (public beta) runs as a cloud session. It begins with the project's repositories and files, the project's instructions and memory, and the `CLAUDE.md` in each of the project's repositories. Some repository configuration is left behind: the thread does not get the `.mcp.json` servers, nor the hooks, permission rules, and `env` from `.claude/settings.json`. It also picks up nothing from the Claude Code setup on your own machine.